Claude Code can run a tool call with no question to the developer when one of the organization's hooks has approved it. The exception is a call that matches a deny or ask rule. For Bash commands, such approval means the command runs outside the sandbox by default. A hook set from the Enterprise Admin Console, on Claude Code 2.1.336 or later, gives this approval by answering `allow`.